A sheet-music publisher's engineer adds up three filtered Claude spending reports, one each for messages, batches and managed agents, and expects the sum to equal the organization's total. It doesn't.

The `products[]` filter of the Usage and Cost Analytics API accepts `messages_api`, `message_batches_api` and `managed_agents_api`. It keeps only rows attributed to the products named. Rows with no product are left out, and so is traffic attributed to a different product. The organization's figures also include Claude Code and Console use.

To see how much was dropped, she runs the read twice over the same range:

```
GET /v1/organizations/analytics/cost
  ?products[]=messages_api
  &products[]=message_batches_api
  &products[]=managed_agents_api
  &starting_at=<UTC midnight>
  &ending_at=<UTC midnight>

GET /v1/organizations/analytics/cost
  ?starting_at=<UTC midnight>
  &ending_at=<UTC midnight>
```

The difference between the two summed `amount` values, in cents, is what the filter excluded.